**Q: Clever trick or bad idea: changing the `RequestOptions` object in middleware to remember state between retries? PHP, Anthropic SDK.**

Bad idea. It is true that the object persists: the Anthropic PHP SDK runs middleware inside its retry loop, so your middleware executes once per HTTP attempt and again on every retry, and each of those runs receives the same `Anthropic\RequestOptions` instance. All the other middleware in the chain share that instance too. The sharing is the reason it must be treated as read-only, since a change made in one place would be seen by every middleware and every later attempt of the request.

Read options from the object when you need them, keep your own state somewhere else, and write the middleware expecting to run more than once for a single SDK call.